A night-shift nurse finishes at an odd hour and wonders whether the assistant she already uses, Claude, has anything for working out what to eat. She doesn't know if a food delivery service can be connected to it at all.

One can. Uber Eats has a listing among the plugins in the Claude marketplace, at claude.com/marketplace/plugins/uber-eats. Its tagline, "Explore restaurants and dishes", matches what she is after: a way to look over places to eat and the food they serve.

To get it, she goes to that address and selects "Add to Claude", a link that opens in a new tab. That is the route the page offers for adding the Uber Eats plugin to Claude.